On the train between job sites, Priya, a construction coordinator, talks to Claude on her phone. She wants to stop a project board from appearing in her chats, but the connector's tool list doesn't show her which tools open it.

The board is the app of an interactive connector, which displays a connected service inside a Claude conversation. Claude for iOS and Android lists a connector's tools without an **Interactive tools** group, so Priya should first note the tool names on the web. She finds them at https://claude.ai/customize/connectors/yours by selecting the connector and looking under **Tool permissions** for **Interactive tools**.

Back on the phone, she selects **+** in the message box, selects **Connectors**, selects the connector to see its tools, and chooses **Blocked** for each tool she noted. Claude then can't use those tools, so requests that opened the board may get no answer.